In testing an event-ticketing back office, the reporting helper keeps producing totals for every venue, although the user told the lead agent early on to cover only the two downtown theaters. It also never uses the sales tool that the developer attached to the lead.

Both symptoms come from how Claude Managed Agents (beta) multiagent sessions isolate work. Each agent runs in its own thread, an event stream with its own conversation history, model, system prompt, tools, MCP servers and skills, taken from that agent's own config. Threads share the container and filesystem, but not history or tools. The subagent never saw the remark about theaters and does not inherit the coordinator's sales tool.

The developer adds the tool to the reporting agent's own config. The coordinator, for its part, has to state the venue limit in the delegated message or write it to disk.